"Red Flags to Investigate" in `calculation-standards.md`, a file of the Pitch Agent plugin's pitch-deck skill in Anthropic's anthropics/financial-services repository, names three mismatches with source data. A projection that differs by more than 5% likely reflects a different base year, a different compound annual growth rate or rounding. A differing multiple likely reflects a different metric definition, such as LTM vs. NTM (last vs. next twelve months) or Revenue vs. Net Revenue. A differing consensus likely means data points were excluded or outliers treated differently. When in doubt, Claude is told to footnote the discrepancy and show the calculation methodology.